**Q: We've run sharded databases for years. Which topics do the database skills in Claude's PlanetScale plugin claim to cover?**

The plugin's listing in the Claude marketplace names eight areas in which its skills give Claude deep knowledge: schema design, indexing strategies, query optimization, transaction handling, sharding patterns, VSchema setup, online DDL operations, and production-safe migration workflows. That description of depth is the listing's own claim. The skills in question are the PlanetScale plugin's expert database skills for MySQL, PostgreSQL, Vitess and Neki, PlanetScale's sharded Postgres offering. For a sharded setup, sharding patterns is one of the topics named explicitly.